A cache read, in prompt caching on the Claude API, has no single price across models. Each rate is a percentage of that model's base input price:

- 10% on models such as Claude Sonnet 4.6
- 5% on Claude Opus 5.6, Claude Opus 5.5, Claude Sonnet 5.6 and Claude Sonnet 5.5
- 2.5% on Claude Fable 5.2, Claude Mythos 5.2, Claude Fable 5.1 and Claude Mythos 5.1